Running containerized apps across several clouds and the user's own hardware as a single platform is the purpose of Control Plane, as its Claude marketplace listing describes it. The clouds named are AWS, GCP, Azure, and Oracle Cloud. The plugin's page, claude.com/marketplace/plugins/controlplane, sums it up in the line "Deploy, scale, and debug cloud apps from one platform".